**The scope of a single EFS application**

An application for Enterprise Frontier Safeguards (EFS) can be described by whom it represents, what it requests and which uses it reaches.

It represents a whole company. The company applies once, normally from the organization in which it plans to use EFS or the data retention exemption described below, and on Claude Platform its other Claude organizations can be linked after approval. The public sector follows a different rule, since every government agency files its own application. Applicants are expected to be established organizations whose details Anthropic can verify from public records.

It can request more than EFS. On Claude Platform the same application covers Enterprise Data Controls. For an organization that already has Legacy zero data retention (Legacy ZDR), it also covers a data retention exemption for Covered Models, which are the models that require data retention. The exemption does not turn Legacy ZDR on.

The uses it reaches begin inside the company. EFS is restricted to the organization's internal use unless Anthropic approves the company to offer EFS to its customers. A product built on Claude for outside users doesn't prevent an application. For EFS, such a product is covered as long as it isn't a promptable offering, the term for a product in which outside people prompt the model and receive open-ended responses. A covered product is set up with one user profile for the whole application.

Submitting is not the same as gaining access, because EFS can be turned on only by companies that Anthropic approves, and review can take several weeks. The program is in beta and is provided under the company's agreement with Anthropic, such as the Internal use only terms, the Commercial Terms of Service and the Service Specific Terms.